For months, a spreadsheet-cleanup agent has relied on context editing in the Claude Messages API, with several edit types configured. Its turns are slow to upload, so the developer wants the server to remember the conversation and take only new messages. That is a message thread: a beta feature set by the `thread` field on `POST /v1/messages`, with the `message-threads-2026-08-12` header on every request. Before switching, the context editing settings need an audit, because a thread accepts exactly one form: `clear_thinking_20251015` with `keep: "all"`. Every other edit type, and `clear_thinking_20251015` with any other `keep` setting, is unsupported on a thread. The developer can remove those settings and use the thread, or keep them and send the agent's requests without `thread`. A long threaded conversation is shortened by starting a new thread from a summary written in the agent's code.